**Questions and Answers on the Sample User-Management API Prompt**

These answers describe the sample Claude Code prompt for a user-management REST API in Anthropic's guide "Scaling agentic coding across your organization."

**What does a successful response look like?**
The prompt supplies the JSON shape directly:

```
{
  "success": true,
  "data": {...},
  "message": "Operation completed successfully"
}
```

**How does an error response differ?**
It sets `success` to `false` and carries an `error` object. That object holds a `code` such as "VALIDATION_ERROR", a `message`, and a `details` array of `field`/`message` pairs.

**Which rules govern errors?**
The format has to be consistent across all endpoints, and validation errors need field-specific messages. The listed HTTP status codes are 200, 201, 400, 401, 403, 404, 409 and 500.

**Does behavior change between environments?**
It does. Error messages should be detailed for development and generic for production. Among its additional features, the prompt also requests environment-based configuration for development, staging and production.

**What are the other additional features?**
They are request/response logging middleware, a health check endpoint (`GET /api/health`), API versioning support (`/api/v1/...`), pagination for user listing endpoints, and basic search for admin user management.

**Where does the code go?**
A clean-architecture layout divides `/src` into eight folders. Request handling belongs in `/controllers`, business logic in `/services` and data access in `/models`. Custom middleware such as auth and validation goes in `/middleware`, route definitions in `/routes`, helper functions in `/utils`, configuration files in `/config` and input validation schemas in `/validators`. Outside `/src`, the `/tests` folder mirrors the src structure, `/docs` holds API documentation, and `/migrations` holds database schema migrations.